Among the session events in Claude Managed Agents, `session.status_idle` carries the report of a refusal. When a safety classifier declines a turn, that turn ends and the session moves to idle, and this event tells your application about it. To confirm that a refusal is the cause, see whether `stop_reason.type` or `stop_details.type` is `refusal`, because either can be the only sign. One caution applies with async tools: later idle events can repeat a refusal that was already reported.